`POST /v1/organizations/spend_limits` sets a per-user spend limit override in the Claude Enterprise Spend Limits API, and it is one way to help a member nearing their cap before they are blocked. The alternatives are approving the member's pending increase request, if there is one, or contacting the member. Raising the cap with the Python SDK looks like this, with `amount` in minor units such as cents:

```python
client = anthropic.Anthropic()

client.beta.organization.spend_limits.set(
    scope={"type": "user", "user_id": "user_01AbCdEfGh"}, amount="75000"
)
```